**The `system` field for describing an output format**

The `system` field of a Messages API request holds the system prompt. Describing a format there is the way to get an output format other than schema-following JSON without a prefill (an `assistant` message placed last in `messages`). End `messages` with a `user` message, and check the returned text, since an instruction doesn't guarantee how the response starts.

```python
import anthropic

message = anthropic.Anthropic().messages.create(
    model="claude-opus-5-6",
    max_tokens=1024,
    system="Format your answer as a numbered list.",
    messages=[{"role": "user", "content": "Can you describe LLMs to me?"}],
)
```